In Claude for Education, Anthropic's commercial product for university partnerships, the user's organization determines which Claude services and features the account can access. That organization is the university, and it may choose to limit certain functionality. What a user can do in the account therefore depends on the choices their institution has made.